To free disk space, a data scientist plans to move a large generated folder that his lab's Claude Code plugin was installed from. He has also noticed that the plugin is missing whenever he opens a terminal inside that folder and starts Claude Code there.

Both points follow from how the plugin was installed: through a `command` plugin source, where a shell command prints the plugin directory, with `"mode": "link"`. In link mode nothing is copied. Claude Code loads the plugin through links to the printed directory at every startup, so the folder must stay where it is for as long as the plugin stays installed.

The missing plugin is expected behavior. A session started in the printed directory, or anywhere below it, doesn't load a link-mode plugin. He should leave the folder in place and start his sessions from a location outside it.